Before tuning a Claude-powered trivia question generator, a developer wants a record of how it performs today. His old script printed one average and discarded the outputs, leaving nothing to inspect later.

The `/claude-api hillclimb` loop, which improves an app against a fixed eval, stores that starting point in the `baseline/` folder of its working directory:

```
baseline/
  results.jsonl
  summary.json
  traces/
    <id>_rep<k>.json
```

`results.jsonl` has one JSON object per case and rep, a rep being one repeated run of a case. `summary.json` is the per-variant header. Each file in `traces/` is a full transcript, one file per rep. Traces are saved for every case, but the analyzer that proposes changes is handed only the train ones. Test cases stay out of its view, so the loop isn't tuned on the cases that decide the final number.